**When I fetch later pages of Claude Academy enrollments, can I send only the `page` value and leave off my filters? And when do I stop?**

Keep the filters. In the Admin API's `GET /v1/organizations/academy/enrollments`, the `page` parameter takes the `next_page` value of the previous response, and you send it with the same filters and order as before. If the first request used `order_by=updated_at`, `order=asc` and an `updated_at[gte]` time, every follow-up request repeats those values and adds `page`.

The stopping signal is `next_page` itself. Continue passing each response's `next_page` as the next request's `page` until a response has `next_page` set to `null`, which marks the last page.